**On-demand compaction is unavailable in threads**

On-demand compaction, the Claude beta feature (header `compact-2026-09-04`) that returns a conversation summary when a request includes the `compaction` parameter, is among the features that message threads don't support. Threads still have a compaction option on three platforms: the Claude API, Claude Platform on AWS, and Claude in Microsoft Foundry. On those, a thread accepts one form of threshold compaction, also called compaction at a token threshold.